`AWS_ACCESS_KEY_ID`, `AWS_SECRET_ACCESS_KEY` and `AWS_AGENTCORE_ROLE_ARN` are the secrets that the GitHub Actions workflows of Anthropic's riv2025-long-horizon-coding-agent-demo repository require. LEARNINGS.md names them directly after its table of required repository variables, which covers settings such as `AWS_REGION` and `AGENTCORE_AGENT_ID`. The repository was built for the AWS re:Invent 2025 demo and is archived and no longer maintained.